When your application cannot carry out a file command that Claude requested through the Claude API's text editor tool (`str_replace_based_edit_tool`), Claude needs to learn which call failed and why. The report travels in a message with the `user` role. Its `tool_result` block identifies the call by repeating the `tool_use` block's ID as `tool_use_id`, explains the failure as a string in `content`, and marks it as a failure with the flag `"is_error": true`.

```json
{
  "type": "tool_result",
  "tool_use_id": "toolu_01A09q90qw90lq917835lq9",
  "content": "Error: Permission denied. Cannot write to file.",
  "is_error": true
}
```